Both the Keycloak administrator and the deployment's operator have testing to finish before a new realm is put to use for a self-hosted Claude Managed Agents deployment. The procedure is called the tests for accepting grants, and the operator's tests are a required part of it. The realm depends heavily on its configuration, because Keycloak accepts the deployment's workload authorization grants without examining `typ`, `agent_id`, or `resource`. The realm setup steps compensate for those three missing checks, so none can be left out.